**Q: No LBO template on hand. What does the lbo-model skill do then?**

It asks you before starting. The lbo-model skill in Anthropic's anthropics/financial-services repository, which completes leveraged buyout (LBO) models in Excel, gives Claude this question for the case where nothing is attached: "Do you have a specific LBO template you'd like me to use? If not, I can use the standard template which includes Sources & Uses, Operating Model, Debt Schedule, and Returns Analysis." If you go with the standard template, Claude is told to copy `examples/LBO_Model.xlsx` as the starting point and populate it with your assumptions.